The PHP backend of a community radio station learns each morning whether the timed playlist-notes agent got going. On good days the producer wants to follow what the agent does next, and on bad days she wants the reason.

Both answers begin from the deployment run, the record of one scheduled execution in Claude Managed Agents (webhooks in beta, header `managed-agents-2026-04-01`). The `deployment_run.succeeded` webhook says only that the run created its session. To follow that session's work, the backend either subscribes to session events such as `session.status_idled` and `session.status_terminated`, or fetches the deployment run and reads its `session_id`. The PHP SDK spells the field `sessionID`, Java uses `sessionId`, and C# and Go use `SessionID`.

After `deployment_run.failed`, no session was created. Fetching the deployment run gives the error details to show the producer. Manual runs emit neither event.